**Add**, the button that submits a Google Cloud KMS key as the customer-managed encryption key (CMEK) on Claude Enterprise, starts a check that can run for up to 30 seconds. If **Encryption key configured.** appears in claude.ai, the key was added and you click **Done**. If **The encryption key couldn't be added.** appears, find the cause and retry. A successfully added key can't be removed or replaced, and it protects data written from then on.